**A Claude Code subagent keeps wrapping up before it has run the tests. Can a hook send it back to work?**

A `SubagentStop` hook can, in either of two ways, matching how `Stop` hooks behave. The first is to return `decision: "block"` with a `reason`:

```json
{
  "decision": "block",
  "reason": "Run the tests before finishing."
}
```

The second is to return `additionalContext` inside `hookSpecificOutput`, where `hookEventName` must also be set to `"SubagentStop"`:

```json
{
  "hookSpecificOutput": {
    "hookEventName": "SubagentStop",
    "additionalContext": "Run the tests before finishing."
  }
}
```

Either way the subagent keeps running and receives your text, so phrase it as an instruction addressed to the subagent.